You may want Claude to request your approval every time it uses one particular tool from a connected app. Open that connector, go to its **Permissions** tab, and change the tool's setting; from then on, Claude is built to ask ahead of each use. Three limits apply: some accounts don't have the option, exceptions to the behavior exist, and organization settings come first for Team and Enterprise members. The setting to choose is **Always ask**.